**Stopping long usage-limit waits in Claude Code's unattended retry mode**

An unattended Claude Code run using retry mode (`CLAUDE_CODE_RETRY_WATCHDOG`) can reach a usage limit that won't reset for a long time. Ending the request in that case, rather than sitting through the wait, became an option in version 2.1.301, released October 15, 2026. The environment variable for this is `CLAUDE_CODE_RETRY_WATCHDOG_MAX_USAGE_LIMIT_WAIT_MS`.